**Four ways Claude Duet gets access to an account, compared**

Claude Duet, Anthropic's agent that works across a user's apps and websites, can reach an account by several paths.

| Path | What the user does | How the credential is handled |
|---|---|---|
| 1Password | Approves Claude Duet's request for a credential in 1Password | It goes to the browser without passing through the model |
| Sign-in form | Types the password into a form inside the Claude app | The form is designed to keep the password from the model |
| Connected app | Connects the service to Claude | The sign-in token never enters the machine where the agent works |
| Taking control | Operates the cloud browser, completes a step, hands it back | Claude doesn't see the page or take screenshots while the user is in control |

The first two paths are the choices offered when a site asks for a password. Anthropic describes the form as cutting both ways for phishing: keeping the password from the model makes it harder for a hidden instruction to extract it, yet the form is itself a target because anything that asks for a password can be imitated.

The connected-app path comes from the Claude Managed Agents design. A placeholder stands in for the credential on the agent's machine, and a proxy located outside that machine inserts the real value only as a request is made.

In the fourth path, Claude's view of the page returns at handback. It resumes with tools that include screenshots, so it can see whatever is on the page at that point, including anything left in a form, and it can use the account the user signed in to.